Before proposing an AI program, a research operations manager at a medical research institute wants to read how other science organizations went about it. She needs advice on oversight rules, on which projects to try first, and on how to grow from there.

Anthropic offers The Enterprise AI Transformation Guide for Life Sciences, a download on its Life sciences AI adoption index page on claude.com. Anthropic describes it as a step-by-step playbook covering three subjects in regulated science: AI governance, pilot selection and scaling. For the manager's wish to see what peers achieved, the playbook includes results from four named organizations, which are FutureHouse, Garvan Institute, Bluenote and Biomni.